Whether an app removes one member or several members from a Zoom Phone shared line group, the granular OAuth scope is the same: `phone:delete:shared_line_member:admin` or `phone:delete:shared_line_member:master`. Adding members uses the write counterpart, `phone:write:shared_line_member:admin` or `phone:write:shared_line_member:master`. The Zoom plugin for Claude sets out these membership scopes in `granular-scopes.md`, its endpoint-to-scope reference in the anthropics/knowledge-work-plugins repository.